# Design Note: A Local Table for Claude API Compliance Groups

This note describes how a reporting tool stores the group objects that the Claude API's List Compliance Groups endpoint (`GET /v1/compliance/groups`) returns. Each object carries seven fields, and the table below records how the tool treats each one.

| API field | API type | Storage decision |
|---|---|---|
| `id` | string | primary key |
| `name` | string | text |
| `description` | string | text |
| `source_type` | string | text |
| `roles` | array of string or null | child table plus a null flag |
| `created_at` | string or null | nullable timestamp |
| `updated_at` | string or null | nullable timestamp |

**Key.** The `id` is the group identifier, a tagged ID string like `rbac_group_012rppKaSVsmTo6NqRDXQXNF`. The tool keys rows on it and stores it as text.

**Roles.** The entries of `roles` are IDs of the roles assigned to the group, such as `rbac_role_01SGBg3kEnZrdsVR2QmyJbvD` and `rbac_role_01HtCd4mFoAseWS3RnzKcwE7`. One row per group and role pair goes into the child table. Because the whole field may be null, the tool records that case with a flag and does not turn it into an empty list.

**Origin.** How a group was created is reported in `source_type`, whose two values are `direct` and `scim`. Reports can group rows on this column.

**Timestamps.** The creation time and the last-update time both follow RFC 3339. Neither column can be declared `NOT NULL`, since the API may return null for `created_at`, for `updated_at`, or for both.